`GET /rest/api/3/webhook/failed` is a Jira Cloud REST API endpoint that returns recent failed webhook deliveries. It appears in the webhooks group of the jira-api skill's endpoint reference in `anthropics/claude-tag-plugins`, next to the endpoint for dynamic webhooks (`/rest/api/3/webhook`) and the one that extends their expiry (`/rest/api/3/webhook/refresh`). Like the rest of the platform API, it sits under `/rest/api/3/` on your site.

```
GET /rest/api/3/webhook/failed
```